The head of a facilities department wants to trial an AI assistant but cannot say which of his team's chores eat the most hours. All he has is a long queue of requests.

Anthropic's Claude Cowork deployment guide suggests that teams in this position ask Claude. The method is to point Claude Cowork at the department's recent intake, whether that is tickets, requests, email volume or whatever system holds the queue, and ask it to categorize the work and tell you where the time goes.

The guide counts this as a Level 1 task in itself, meaning that Claude is handed real work and returns a finished deliverable instead of only answering questions. It also cites a precedent: Anthropic's Legal team did exactly this with 742 Jira tickets, and the analysis reshaped how they structure intake.